**When the human reviewer becomes the bottleneck**

If an agent produces code and the proof that it works arrives late, somebody has to inspect everything the agent wrote, and that person slows the whole process. The lateness is built into the traditional workflow: minutes for CI, days for a tester, weeks for production. The remedy is to let the Claude session run the tests, run the build, or take the screenshot itself, repeating until the check succeeds, so only passing work reaches the engineer. In Claude Academy's AI-native SDLC playbook, this remedy is named the feedback loop.